**Refactoring Walkthrough: Splitting an `ask()` Function for Claude Managed Agents (TypeScript)**

Request-and-response habits lead many developers to write this for a Claude Managed Agents (beta) session. Here `sendMessage` is an application helper that posts a user message to the session, and `openStream` is one that opens the session's SSE connection.

```ts
await sendMessage(sessionId, text);
const stream = await openStream(sessionId);
```

**Step 1: name the gap.** The stream carries only what happens after it opens. It replays neither past events nor the session's current state, so anything emitted between the two lines is never seen on it. Quick status transitions are typical casualties.

**Step 2: count the second cost.** If the connection opts in to live previews (incremental `event_delta` text for a message still being generated), a late open can forfeit them too. Once a model request is under way, a newly opened connection gets no deltas for that in-flight event.

**Step 3: swap the lines.** Stream-first ordering has the connection open before any event is sent:

```ts
const stream = await openStream(sessionId);  // opens SSE connection
await sendMessage(sessionId, text);
```

**Step 4: give the past its own call.** Reordering protects the turn being started, but it tells the client nothing about earlier turns. A function that needs the complete record should read `GET /v1/sessions/{id}/events`, a paginated list. The same list is how to read status transitions or other events that a late-opened stream missed.

After the refactor, the two jobs are separate:

| Job | Endpoint |
| --- | --- |
| Follow events live, from connection onward | `GET /v1/sessions/{id}/events/stream` |
| Load the session's full history | `GET /v1/sessions/{id}/events` |